`$block->type === 'thinking'` is a valid test for a thinking block, the content block that carries Claude's extended thinking, in the Anthropic PHP SDK. It picks out the same blocks as `$block instanceof ThinkingBlock`. The difference lies in static analysis, since the `instanceof` form also narrows the type of `$block` for PHPStan.

```php
foreach ($message->content as $block) {
    if ($block->type === 'thinking') {
        echo $block->thinking;
    }
}
```